The IT administrator for a chain of dental clinics wants one script that sets up a shared message box for each new office, changes who gets emailed about it, and removes it when an office closes.

These are Zoom Contact Center inbox operations, and each is tied to a granular OAuth scope, a permission string the app requests. The granular scopes reference in the Zoom plugin for Claude (`anthropics/knowledge-work-plugins`) lists them:

| Task | Scope |
|---|---|
| Create an inbox | `contact_center:write:inbox:admin` |
| Get an inbox or its email notification list | `contact_center:read:inbox:admin` |
| Update an inbox or its email notification | `contact_center:update:inbox:admin` |
| Delete inboxes | `contact_center:delete:inbox:admin` |
| List inboxes | `contact_center:read:list_inboxes:admin` |

Listing all inboxes uses its own resource, `list_inboxes`, separate from getting one inbox. Email notifications share the plain `inbox` scopes, so his script requests all five.